**Q: Our code routes every error starting with `credential_` to the credentials handler. A reviewer says that's a bug. Why?**

Your reviewer is right about one code. In the Claude Tag API (beta, Claude Enterprise organizations only), `credential_host_restricted` can come from a request that changes a Bundle's domain entry as well as from a credential request. The status is `400` in both cases, but the messages differ. For a domain entry, it reads:

```text
match.hosts: a network rule of the organization that this API cannot change blocks requests to a host
```

For a credential, the message begins with `allowed_hosts` or `auth.token_endpoint`. Route on the kind of request you sent, because the fixes differ: in the domain entry case, you drop the host or change the block entry in claude.ai.